Anthropic's Verification Portal asks the admin to redo certain steps when connecting an AWS account for Amazon Bedrock zero data retention (ZDR) for end customers. The admin signs in to the chosen organization even with an active browser session, and links the AWS account even if it's already linked there, picking **Customer use** if asked about the account's purpose. The single skippable action is accepting the **Platform Zero Data Retention terms**, and only when the company has accepted them already. Terms missing from the portal are a matter for your Anthropic account team.